Helen runs a small architecture studio. One of her designers spent weeks working through a project with Claude, and she has been asking him to paste chats into emails so that the studio has a record.

The studio is on a Team plan, one of the two Claude for Work plans alongside Enterprise, and Helen is its designated Primary Owner, the person who manages members' accounts and their data. In that role she can request access to a member's user data through data exports.

A data export may contain the member's conversations with Claude, the files that the member uploaded, and usage patterns. Rather than relying on pasted fragments, Helen can request an export. The designer should also understand that his conversations and uploads in the Work account may appear in one.